**Whether oversized files skip Inference hooks file validation**

A file larger than the size limit for Inference hooks file validation may be accepted without validation, and the Claude Compliance API feed (`GET /v1/compliance/activities`) records that setting. Two cases leave it null or absent. One is a save that omitted a setting unavailable to the organization. The other is the record created when the organization's Inference hooks setting was turned on (that record has `enabled` set to false), unless file validation was on. The field is `allow_files_over_limit` on the `inference_hooks_config_updated` activity.